# Decision guide: which Anthropic TypeScript SDK version does a Managed Agents project need?

Find each capability that your project uses, then install at least the highest version among your matches. Every row names the Anthropic TypeScript SDK release that added the item in September 2026.

| If the project needs | Added in |
|---|---|
| Auto mode tool permissions for Managed Agents | 0.125.0 (2026-09-10) |
| A public GitHub repository mounted in a session with no `authorization_token` | 0.125.0 (2026-09-10) |
| `claude-opus-5-5` | 0.128.0 (2026-09-22) |
| Inline tool definitions, or MCP tool-list pinning (beta) | 0.128.0 (2026-09-22) |
| `claude-sonnet-5-5` | 0.129.0 (2026-09-28) |
| Typed event type values in the events list filter | 0.129.0 (2026-09-28) |
| A refusal stop reason and `stop_details` on session idle events | 0.130.0 (2026-09-30) |
| Repository error types among session errors | 0.130.0 (2026-09-30) |
| The `transport` object on Tunnel, or the relay `token` (MCP tunnels beta) | 0.130.0 (2026-09-30) |

**Repositories.** Mounting without a token was added for public GitHub repositories. A project that mounts one and also wants to handle repository error types needs 0.130.0, not 0.125.0.

**Refusals.** To recognize a refusal when a Managed Agents session goes idle, choose 0.130.0, which put both the refusal stop reason and `stop_details` on the idle event.

**MCP tunnels.** MCP is the Model Context Protocol, and its tunnels feature was in beta in 0.130.0. The `transport` object on Tunnel is read-only. The relay `token` is a one-time value returned in the create response, so read it from that response.